**Troubleshooting: a Claude Security project's owner has left**

*Applies to Claude Security, the vulnerability-scanning capability in Claude, in beta on Enterprise plans.*

**Symptom: nobody knows who owns the project now.**
When an owner is removed from the organization, the project passes to a member who holds the Full role on it. Full is the sharing role that manages findings, settings, and access. If no member has Full, ownership moves to the organization's Primary Owner or an Owner, and this happens even when the project was private.

**Symptom: the new owner sees findings for a repository they can't open on GitHub.**
This is expected. The person who inherits a project can see its findings regardless of their GitHub access to the repositories involved.

**Symptom: the project still lists the departed person as owner.**
Check whether the project is paused. A paused project keeps its old owner until one of two things happens: scanning resumes, or someone with the "Manage all projects" permission transfers it. Admins decide which roles can manage all projects, as well as which can view or triage all projects and which can create them, by configuring capabilities in custom roles. If no one on your team has the permission, ask an admin.

**Prevention.**
Click "Share" in the project and give the intended successor the Full role. The other two roles don't determine succession: Triage lets a member view findings, update their status, and start fixes, and View is the viewing role. A project can also be shared with the entire organization.